**Letting any server instance handle any round of an MCP tool call**

An operator running several instances of an MCP server may want each step of a multi-question tool call to work on whichever instance receives it. That is possible when the server keeps nothing in memory or in storage between questions and the client carries the context gathered so far. The Azure DevOps bug-resolution example in Model Context Protocol SEP-2322 (created 2026-02-03, a Final proposal that doesn't reflect later protocol changes) works this way over two elicitation rounds for an ephemeral tool. The field that moves the context through the client is `requestState`.